**Stopping a runaway query, then confirming it stopped**

A finance analyst launched a month-end query against Amazon Redshift and noticed seconds later that she had forgotten a date filter. She wants it halted.

The redshift-api skill reference, part of the redshift plugin in Anthropic's claude-tag-plugins repository, covers this with the Amazon Redshift Data API action `CancelStatement`. It is sent as `POST /` with the header `X-Amz-Target: RedshiftData.CancelStatement`, and the body carries the statement's ID:

```json
{"Id": "..."}
```

The response is:

```json
{"Status": true}
```

That `true` is not proof. Cancellation is best-effort and does not guarantee that the query stopped. The analyst should therefore send the same `{"Id": "..."}` to `DescribeStatement`, the action that reports a statement's `Status`, and check there whether it reads `ABORTED`, is still `STARTED`, or has already reached `FINISHED`.